# Glossary: Editing a Live Claude API Conversation

**Prompt cache.** A Claude API feature that bills an already-seen request prefix at the model's cache-read rate. Changing content inside the prefix restarts it.

**Preserved-thinking check.** A validation that some Claude models run on thinking blocks, the reasoning that the model produced in earlier turns. Each block is tied to the conversation it came from, and editing `system`, `tools` or earlier messages invalidates it. The list of checked models and the consequence of failing both change with releases.

**Append-only discipline.** The practice of freezing `system` and `tools` for a session and only adding to the end of `messages`. The edits that invalidate thinking blocks are the ones that restart the cache, so this single habit guards both.

**Mid-conversation system message.** A `role: "system"` message placed inside `messages`. It delivers new instructions without touching top-level `system`, so the cached prefix survives. Model availability varies.

**Turn-scoped reminder.** Text marked with `clear_at`, for guidance that should not persist. It too is available only on some models.

**`tool_addition` / `tool_removal` blocks.** The append-only substitute for rewriting `tools`. Where the model offers them, the tool set changes and the prefix stays cached.

**Rejection.** The default result of an invalid edit wherever the check is enforced.

**Dropped thinking block.** A block that failed the check and that the API discarded because the developer opted into dropping instead of rejection. A beta header is needed for the opt-in request field and also for the response's list of dropped blocks. Dropped blocks are not billed. The session may still end up more expensive, since the messages cache changes from that block onward and the model may reason again to rebuild what was lost.